A narrow pass and an empty result summarize what automated cost search achieved on earlier Claude models. The narrow pass reached a configuration costing 61% less within 2 points, Claude Sonnet 5 at `low`, by cutting effort and stepping down from Claude Opus 5; edits to the prompt gave nothing durable. It held the band set in advance by a fraction of a task yet finished under the stricter floor used for the search's own verdicts. The empty result came from starting on the lower-cost model at default effort. Anthropic ran both searches on tau2-bench retail.